# Worked Example: Switching Models Between Turns in the Python Claude Agent SDK

A session started with streaming input, meaning that it receives messages over time, can change its model and permission mode while running. Python's `query()` returns a plain iterator without control methods, so the setters `set_model()` and `set_permission_mode()` live on `ClaudeSDKClient`. (TypeScript places `setModel()` and `setPermissionMode()` on the object that `query()` returns.)

```python
import asyncio

from claude_agent_sdk import AssistantMessage, ClaudeAgentOptions, ClaudeSDKClient

async def ask(client, text):
    await client.query(text)
    model = ""
    async for message in client.receive_response():
        if isinstance(message, AssistantMessage):
            model = message.model
    return model

async def main():
    options = ClaudeAgentOptions(model="claude-sonnet-5")
    async with ClaudeSDKClient(options=options) as client:
        print(await ask(client, "Reply with exactly: ready"))
        await client.set_model("claude-opus-5")
        await client.set_permission_mode("acceptEdits")
        print(await ask(client, "Reply with exactly: done"))

asyncio.run(main())
```

The helper sends one prompt, reads the response to its end, and records `AssistantMessage.model`, which names the model that answered. Both setters run after the first response and before the next `client.query(...)`. On the Claude API, the output is `claude-sonnet-5` followed by `claude-opus-5`.

The switch has a cost. Every model keeps its own prompt cache, so the first request to `claude-opus-5` recomputes the whole conversation uncached, at that model's rates.

Going back requires naming the model. An argument-free `set_model()` selects Claude Code's default model and ignores the value given in options, so returning here takes `await client.set_model("claude-sonnet-5")`. One further effect concerns the auto permission mode: if auto mode doesn't support the new model, a session in auto mode changes to `default` mode.